GPLv3's appendix, "How to Apply These Terms to Your New Programs", states that the GNU General Public License does not permit incorporating the program into proprietary programs. It notes that the author of a subroutine library may consider it more useful to permit linking proprietary applications with the library. Such an author is told to use the GNU Lesser General Public License instead, but first to read https://www.gnu.org/licenses/why-not-lgpl.html. This passage ends the license text in THIRD_PARTY_NOTICES.md in anthropics/skills.